The `bucket_width` parameter of `GET /v1/organizations/usage_report/messages`, the legacy usage report in the Claude Admin API, controls how recent the token counts can be. With `1h` or `1m`, the report includes the current day, trailing real time by about 30 minutes. A bucket is published only once it has ended, so the hour or minute in progress is absent. With `1d`, the data stops at the last UTC midnight and shows nothing from today. This report is available to Console organizations and on Claude Models on Google Cloud (Anthropic managed), but not on Claude Platform on AWS.